It is the last week of the quarter, and a finance analyst finds that a skill his admin configured for the chat agent isn't loading. He has a session running and asks what to type to find the cause and the remedy.

The claude-tag-troubleshoot plugin, a Claude Code plugin in Anthropic's anthropics/claude-tag-plugins repository for setting up and debugging the @Claude agent, provides one command for this:

```
/claude-tag-troubleshoot:debug-plugins
```

It has a short form as well:

```
/debug-plugins
```

Either form runs the plugin's `debug-plugins` skill against the current session and reports findings with specific fixes. That skill is an in-container diagnostic that inspects mount directories, the launch command and startup logs to determine which configured plugins and skills loaded, which failed, and why. Because the command targets the current session, the analyst should run it in the session where the skill is missing.